The memory tool on Claude Platform, which stores files across conversations for Claude 4 and later models, is eligible for zero data retention (ZDR). The eligibility has a condition: restrictions apply to Covered Models. Memory storage for this tool is client-side, held in the developer's own application, so the developer controls data retention for the memory files.